An esports tournament platform decides who may call its self-hosted Managed Agents server through a permission system that its own team built. When the organizers ask to see which bracket-assistant sessions look risky, nobody can find such a page in the console.

The page would come from risk detection, which reviews agent sessions and flags high-risk ones. It is off whenever a deployment uses its own authorization service, as this one does.

A second deployment choice has the same effect. Risk detection is also off on a server that is set up for several tenants, or set up to reject calls with no workspace. For that tenant and workspace case, the startup log contains `risk_detection.serve stays off`, so a search for that text shows whether it applies.